An Amazon S3 bucket can still be turned down when you attach it to a workspace as customer-owned storage (External Storage) under Enterprise Frontier Safeguards, which is in beta. What you do depends on which part of the Admin API attach request failed. A failure for `transcripts_storage` needs your Anthropic account team, while one for `safeguards_storage` is handled as it is at activation, which can mean registering a new bucket name with separate key and roles. Where your IAM roles have fixed names, prior use of the AWS account by another organization is an additional possible cause. The failing check is `already_registered`.